**Q: I diffed consecutive payloads and the history is byte-identical, yet a pre-4.6 Sonnet agent with thinking keeps rewriting cache after tool runs. What am I missing?**

The change happens on the Claude API's side, so your diff can't show it. On Sonnet models before Sonnet 4.6, Opus models before Opus 4.5, and Haiku models through Haiku 4.5, a regular (non-tool-result) user message sent with thinking enabled strips previously cached thinking blocks from context. Every message after the first stripped block falls out of the cache.

Check the pattern in `usage`: `cache_creation_input_tokens`, the count of tokens written to cache, spikes on turns where a plain user message follows tool use.

Sonnet 4.6 and later, Opus 4.5 and later, and Claude Haiku 5.5 preserve previous-turn thinking blocks by default and keep the messages cache valid.